"Can't you just use my bank feed as the month's record?" asks the owner of a small electrical contracting firm on Xero. The month-end-prep skill in Anthropic's Small Business plugin says the feed is not enough. The Xero connector's `get_bank_account_transactions` tool returns bank-feed lines, both reconciled and unreconciled, but it is not the monthly register by itself, and the tool's own description says not to treat it that way.

The parts hold different things. Bills and invoices, read with `get_bills` and `get_invoices` with `include_line_items=true`, carry the coded detail. The bank queue carries what has and has not been matched to a document. Since Xero offers no single monthly register read, Claude pulls all three for the close.